`bucket_name` and `organization_id`, the values from your apply command, make up the path where Sealed Safety Data arrives in a Google Cloud Storage bucket for Enterprise Frontier Safeguards (EFS, in beta). The folder is `<organization_id>/safeguards-data/slab/`. After sending test requests to the workspace, list it:

```bash
gcloud storage ls gs://acme-claude-retention/8a3f2c1e-5b7d-4e9a-a1c6-2f4e8d0b7c35/safeguards-data/slab/
```

Here `acme-claude-retention` is the bucket name, and the organization ID follows it. Contact your Anthropic account team if the command still stops with "One or more URLs matched no objects."